**How do I tell whether proxy-only egress actually took effect on the Claude apps gateway?**

Read the boot log. When proxy-only egress (v2.1.277 or later, enabled with `CLAUDE_GATEWAY_PROXY_IS_EGRESS_BOUNDARY=1`) is active, this line appears at the default log level, with your proxy's host filled in:

```text
network: proxy <host> is the egress boundary
```

Setting the variable doesn't guarantee activation. Three conditions must hold: `HTTPS_PROXY` or `HTTP_PROXY` is set, `NO_PROXY` and `no_proxy` are empty, and `CLAUDE_GATEWAY_ALLOW_LOOPBACK` isn't turned on. If one isn't met, the log shows a warning naming the variable, and the gateway keeps its default behavior. Once the mode is active, the gateway stops checking resolved addresses for proxied hostnames, so the proxy's allowlist must be at least as strict as the gateway's own check.